For an internal status page, Lucía wants to show the most recently created certificate on a tunnel, and she has started writing a sorting function to find it.

She can skip the sort. The Claude API's List Tunnel Certificates endpoint, `GET /v1/tunnels/{tunnel_id}/certificates`, returns two top-level fields. The first, `data`, is an array of `BetaTunnelCertificate` objects ordered by `created_at` descending, so the newest comes first. The second, `next_page`, is a string cursor for the next page, or null if no more results exist.

Lucía reads the first element of `data` on the first page. With the default settings, that is the newest certificate that is not archived, since archived ones are excluded unless `include_archived` is set. The Tunnels API is in research preview, requires `anthropic-beta: mcp-tunnels-2026-06-22` and may change without a deprecation period.